**Q: I manage my dotfiles by hand and don't want Claude Code's installer editing my PATH. Is there a way to stop it?**

Set `CLAUDE_CODE_INSTALL_SKIP_PATH` to `1`. With that value, neither the Claude Code installer nor the `claude install` command adds `~/.local/share/claude/bin` to `PATH` in your shell startup files. On Windows, the same variable keeps the directory from being added to your user `PATH`.

Timing matters here: set the variable in your shell before you install.

```bash
export CLAUDE_CODE_INSTALL_SKIP_PATH=1
claude install
```

In Windows PowerShell, the assignment is `$env:CLAUDE_CODE_INSTALL_SKIP_PATH = "1"`. The variable requires Claude Code v2.1.361 or later.